**Removing a whole path or only one word in Claude Code**

With `src/utils/foo.ts` just typed into the Claude Code prompt, there are two ways to delete backward. Erasing only the previous word takes `Option+Delete` on macOS or `Ctrl+Backspace` on Windows. Erasing the complete path in one press, slashes and dot included, takes the shortcut that stops only at whitespace, which is `Ctrl+W`. A `--flag=value` disappears in one press the same way, and what was removed is kept for pasting. Claude Code follows these readline conventions from v2.1.261 onward.